**Two things in the Claude Managed Agents Console session viewer: how do I hop between every mention of a tool, and how do I send a teammate to the exact one that broke?**

For hopping, type the tool name into the **Filter events** box on the transcript and press Enter to step from one match to the next. The box also matches an event's ID, its type, or text.

For sharing, append `?event={event_id}` to the session URL, substituting the ID of the event in question. That deep link points to the specific event, which makes it useful in an error report. The viewer is available to Developers and Admins only, so your teammate needs one of those roles.